To find out who belongs to a Claude Enterprise group, request its membership with an Enterprise Admin API key holding `read:rbac_groups`. Results arrive in oldest-first order as `rbac_group_member` records, each giving the person's `user_id` and `email` along with `rbac_group_id` and `created_at`. The Admin API path is `GET /v1/organizations/rbac_groups/{rbac_group_id}/members`, and this Python SDK loop prints each address:

```python
client = anthropic.Anthropic()

for member in client.beta.organization.rbac_groups.members.list(
    "rbac_group_01UvWxYzAbCdEfGhIjKlMn", limit=100
):
    print(member.email)
```